**Credentials to withhold from a Managed Agents agent**

Developer API keys and Claude API access tokens should never be handed to an agent that uses async tools in Claude Managed Agents (beta, header `managed-agents-2026-04-01`). Async tools are called from scripts, and a script can act with every credential available to its calls. Given either of these two credentials, the script can confirm its own call without waiting for you to allow it.